**Three assumptions behind a per-share cash flow value**

A report that states a per-share value from discounted cash flow (DCF) must, under Anthropic's initiating-coverage skill, also support three assumptions. The weighted average cost of capital (WACC) needs its calculation broken down, the terminal growth rate needs a rationale, and the terminal margin needs to be justified. An explanation of the method and a discussion of the sensitivity analysis accompany them. Together these items make up DCF Analysis, one part of the report structure defined in the skill's Task 5 reference in the anthropics/financial-services repository.